**My notes list Security center as a beta feature of Claude Enterprise. Is that still accurate?**

Your notes are out of date. Security center went out of beta on December 9, 2026, for Claude Enterprise organizations. The announcement named only that type of organization, so keep "Claude Enterprise" as the condition when you update your notes and drop the beta label.

If you are looking for the related developer documentation, the release note for this change pointed readers to the page "Security posture in the Compliance API."